**Advisor tasks covered by a Claude plugin**

Preparing for a meeting and following up afterward are two of the tasks for which Anthropic has packaged advisor skills for Claude. The same set of skills also handles reviews of portfolio rebalances, briefs on estate and tax matters, and compliance review. All five areas belong to one plugin, which Anthropic publishes under the name Claude for Financial Advisors.